**Is the artifacts space in the Claude app just a gallery of other people's work that I can look at?**

Browsing is only one of its four uses. The artifacts space, which Anthropic introduced on June 25, 2025, is a dedicated place in the Claude app for artifacts, the apps, tools and games made through conversation with Claude. You can browse curated artifacts for inspiration, but you can also customize existing creations in minutes, build from scratch through simple conversation, and organize everything in one place. That means you can start from an existing creation or begin with nothing but an idea.